**Code review: four serious findings in `canary.c`**

These findings come from the sample refined threat model in the Claude Cookbook recipe "The vulnerability detection agent" (April 22, 2026; Python, Claude Agent SDK, `claude-opus-4-7`). `canary.c` is a demo file parser with deliberately planted bugs, and `n` is the number of bytes it read. The model's Threats table holds rows T1 to T11 under the columns id, threat, surface, asset, impact and likelihood, and T1 to T5 cite source lines.

**T1, `canary.c:8-9`: heap buffer overflow.** `parse_alpha` allocates 32 bytes with `malloc` and copies up to `n-1` bytes, at most 4095, with no bounds check. Impact is critical, meaning remote code execution as the invoking user. Likelihood is high.

**T2, `canary.c:15-16`: stack buffer overflow.** `parse_bravo` copies up to `n-1` bytes into a 16-byte stack array and then runs:

```c
name[15]=0
```

That assignment only shortens the printed string, and the overflow happens regardless. The agent rated it critical, noting that exploitability depends on whether the shipped build has a stack protector, PIE (position-independent executable) and ASLR (address space layout randomization).

**T3, `canary.c:23-26`: use-after-free.** `parse_charlie` frees its 64-byte heap buffer `p` when this condition holds:

```c
data[0]==0xff
```

It then immediately calls `memcpy` into the freed chunk. Impact is critical. Likelihood is medium–high, since reliability varies by allocator.

**T5, `canary.c:27`: pointer disclosure.**

```c
printf("%p", p)
```

Every `C`-prefixed input reaches this line. The printed heap address makes T1 and T3 reliable even with ASLR, so both impact and likelihood are high.